A Python developer listing a Claude Enterprise organization's plugins through the Plugins API writes no `anthropic-version` header, because the SDK supplies it:

```python
client = anthropic.Anthropic()

plugins = client.organization.plugins.list(owner_type="organization", limit=20)
```

The endpoints hang off `client.organization`. Porting the code changes that accessor to `$client->organization` in PHP, `client.organization()` in Java or Rust, and `client.Organization` in Go or C#. From a terminal, the `ant` CLI offers them under `ant organization` and handles the header too.